**Q: For the Gateway base URL in Claude Desktop on 3P, I put `https://llm-gateway.example.corp/v1`, since our messages endpoint lives under `/v1`. That's right, isn't it?**

Not quite. Drop the trailing `/v1`. Claude Desktop on third-party (3P) adds `/v1/messages` to the address itself, so the **Gateway base URL** field in the **Gateway credentials** card takes only your gateway's address:

```
https://llm-gateway.example.corp
```

With that value, the app's model requests go to `https://llm-gateway.example.corp/v1/messages`, the Anthropic Messages API endpoint that your gateway must implement. You'll find the field under **Developer > Configure Third-Party Inference…**, in the **Connection** section, once **Inference provider** is set to **Gateway**.